**The four causes behind `the user declined the request`**

`the user declined the request` is the `error_description` shared by four causes of `error=access_denied` in Claude Platform OAuth linked billing (beta):

1. The person clicked **Cancel**.
2. The approval page offered no organization.
3. The app's **Who can link** setting blocks linking.
4. The app isn't live and the person isn't a test user.

Only the first is a real refusal, and the text can't show which one happened. An app shouldn't assume the person declined.